**From `workflow_run.created` onward: progress events of a run**

`workflow_run.created` announces a new workflow run in a Claude Managed Agents session. After that, `workflow_run.status_running` says that the run is running and `workflow_run.status_idle` says that it is idle. Each phase of the run is bracketed by `workflow_run.phase_started` and `workflow_run.phase_ended`. Threads that the run creates are not reported in this namespace. They appear as `session.thread_created` events, and on those events `workflow_run_id` holds the id of the run that created the thread.